**Q: My code never holds the original future from the Anthropic Java SDK's async client, only one chained off it. Will canceling that one stop the request? And what about streams?**

Yes, provided you run version 3.19.0 (2026-12-09) or later of the Anthropic Java SDK on Java 9 or later. That release made canceling a future derived from an asynchronous method's `CompletableFuture` act like canceling the original: the HTTP request in flight is aborted, no further retry is sent, and a response that still arrives is closed.

Closing an `AsyncStreamResponse` or an `AutoPagerAsync` does the same while it is still waiting for its response. Before 3.19.0, a canceled request ran to completion in the background. Be aware that `orTimeout` and `completeExceptionally` still leave the request running.